**Saying yes to a file while the job is running**

Hana, a lab coordinator, happens to be at her desk when her weekly job starts in Claude Desktop on 3P. The job is a scheduled task that needs to send an equipment log to a managed MCP server, a connector deployed by her administrator. She has never saved an approval for it.

In Claude Desktop 20.10192.0 or later, she can allow the file in that run, whatever value the administrator gave `mcpScheduledTaskApprovalLifetimeDays`, including `0`. Hana first allows the tool's call in the run. Because the call sends a file, Claude then asks about the file itself, unless the approval prompt already showed the file. The same sequence applies to a call that returns a file.

The question has a time limit. If Hana walks away and gives no answer within five minutes, Claude doesn't exchange the file.